The `pause_turn` stop reason signals that the Claude API has interrupted its server-side agentic loop, the loop in which it executes calls to server tools (tools Anthropic runs, such as web search). The API might do this when a turn runs long. Claude's turn is unfinished at that point. Sending the paused response back unchanged in a later request lets Claude carry on with it.